**advanced-workflows.md (command-development skill)**

The file `advanced-workflows.md` is a reference document in the command-development skill of the plugin-dev plugin, kept in Anthropic's claude-plugins-official GitHub repository at `plugins/plugin-dev/skills/command-development/references/advanced-workflows.md`. Its subject is multi-step Claude Code slash command sequences and composition patterns. It describes advanced workflows as ones that combine multiple commands, coordinate state across invocations, and create sophisticated automation sequences, so that complex functionality is built from simple command building blocks.